A florist's web developer started hand-building HTTP requests in Ruby to get bouquet names from Claude, and wonders whether there is a shorter route to a first working call.

The Anthropic Ruby SDK provides one. Install the gem:

```bash
gem install anthropic
```

Then require it, create a client and call `client.messages.create`:

```ruby
require "anthropic"

client = Anthropic::Client.new

message = client.messages.create(
  model: :"claude-opus-5-6",
  max_tokens: 16000,
  messages: [
    { role: "user", content: "Suggest a name for a bouquet of peonies and sage." }
  ]
)

message.content.each do |block|
  puts block.text if block.type == :text
end
```

The call takes three things: `model:`, here the Symbol for Claude Opus 5.6; `max_tokens:`; and `messages:`, an array of hashes with `role:` and `content:`. With no arguments, `Anthropic::Client.new` resolves credentials from `ANTHROPIC_API_KEY`, `ANTHROPIC_AUTH_TOKEN` or an `ant auth login` profile. The reply's `content` can mix block types, hence the check for `:text`.